The form in which a document exists decides which source struct to give `anthropic.NewDocumentBlock`, the document-input helper of the Anthropic Go SDK for the Claude API. When the PDF is available at a web address, pass the link in `URLPDFSourceParam`. For content that is plain text, put the string in `PlainTextSourceParam`. PDF bytes encoded as base64 belong in `Base64PDFSourceParam`.

```go
anthropic.NewDocumentBlock(anthropic.URLPDFSourceParam{URL: "https://..."}) // PDF at a URL
anthropic.NewDocumentBlock(anthropic.PlainTextSourceParam{Data: "..."})     // plain text
anthropic.NewDocumentBlock(anthropic.Base64PDFSourceParam{Data: b64})       // b64: base64 PDF
```